The Zoom Meeting SDK and RTMS supply different kinds of events, according to the partner-built Zoom plugin's guide "Retrieve Meeting Details and Subscribe to Events". The Meeting SDK provides in-meeting events: `onUserJoin`, `onActiveSpeaker`, `onUserUpdate` and `onReceiveChatMsg`. RTMS provides real-time media, which the guide describes as participant events plus audio/video streams and transcripts.